**Troubleshooting: first run of the Code tab in the Claude desktop app**

The Code tab is where the Claude desktop app runs Claude Code. These are the snags that can come up between launching the app and starting a session.

**"I can't see a tab called Code."** After launching Claude and signing in with your Anthropic account, look at the top of the sidebar. The tabs may be displayed as icons only, and hovering over one reveals its name.

**"Clicking Code asks me to upgrade."** Subscribe to a paid plan before going further. Starting out in the Code tab requires Pro, Max, Ultra, Team, or Enterprise. If you use an Anthropic Console API key or a third-party provider, the desktop app has a separate exception to the subscription requirement that covers your case.

**"It wants me to sign in online."** Complete that sign-in and then restart the app.

**"I get a 403 error."** Go through authentication troubleshooting.

**"Do I need Node.js first?"** No. Claude Code is included in the desktop app, so the Code tab works without Node.js or the CLI.

**"My terminal doesn't have a `claude` command."** The terminal command comes from the CLI, which is installed separately from the desktop app.

**"The environment control isn't under the prompt box."** A new session that shows the environment above the prompt box indicates the earlier layout. Where the row is under the prompt box, the environment selector is its first control: pick the top entry in the **Local** group, click the project folder control beside it, select **Open folder…**, and choose your project's directory.